Pigment is a plugin listed in the Claude marketplace. It lets users analyze business data and build planning models in their Pigment workspace, and the requests are made in natural language. The building side covers custom Pigment models, metrics and boards. Its marketplace tagline reads "Analyze business data and build planning models in your Pigment workspace".